**We have three human moderators and far too many comments. Can the Claude API help decide what gets removed automatically and what lands in their queue?**

Yes. Ask Claude to assign each comment a risk level and let your own system route on that number. Anthropic's example scale runs from 0 (no risk) through 1 (low) and 2 (medium) to 3 (high), returned as a `risk_level` field in JSON. A graded result is more flexible than a yes-or-no verdict: it plugs into a larger pipeline that filters some content automatically and flags other comments for human review. One possible policy blocks high-risk messages outright and sends users who accumulate many medium-risk messages to a moderator. You can adjust how aggressive the moderation is by changing which levels trigger which action.